**What was Doctolib already automating with Claude before the remote coding agents came along?**

Doctolib's remote agents build on workflows that had run for more than a year at the time of Anthropic's case study. One is a scheduled job that updates technical documentation with every code change. Another is automated Claude reviews on Doctolib's main infrastructure repository. Early on, the team also used Claude Code to replace its entire legacy visual regression testing infrastructure. Nicolas Klarman, Staff Engineer at Doctolib, said of that project: "We completed the migration in hours, not weeks."